**Your own settings for a single Claude Code project**

Sometimes a Claude Code setting should apply to you alone and only in one project, without reaching teammates through git. Write it in the JSON format used by `settings.json` and place it in `.claude/settings.local.json`. Once Claude Code itself saves a setting there, the file becomes gitignored, which suits its role as a personal file.